Claude Code's built-in `auto` default, which starts sessions in auto mode when no flag or setting chooses a permission mode, has a minimum version that differs by platform:

- macOS, Linux, and WSL: v2.1.228 or later
- Native Windows: v2.1.233 or later

Below those versions, Manual is the built-in default. On versions from these minimums up to v2.1.283, the `auto` default also depends on having a Pro, Max, Ultra, or Team plan and a session that fetches feature flags.